**How to package a finished skill with skill-creator**

The skill-creator skill, part of the financial-analysis vertical plugin in Anthropic's GitHub repository anthropics/financial-services, guides the building of skills. A skill is a modular, self-contained package made of a required SKILL.md file and optional bundled resources such as scripts, references and assets. Step 5 of its creation process is packaging. Once development is complete, the skill must be turned into a distributable .skill file that gets shared with the user.

1. Confirm that development is done. Packaging follows the editing work on SKILL.md and the bundled resources.

2. Run the packaging script on the skill's folder:

```bash
scripts/package_skill.py <path/to/skill-folder>
```

3. To choose where the package is written, pass an output directory as a second argument. This argument is optional:

```bash
scripts/package_skill.py <path/to/skill-folder> ./dist
```

4. Read the result. The script validates the skill automatically before it packages anything. When validation passes, it creates a .skill file named after the skill, so a skill called `my-skill` yields `my-skill.skill`. That file includes all of the skill's files and maintains the proper directory structure for distribution.

5. If validation fails instead, the script reports the errors and exits without creating a package. Fix the validation errors it lists, then run the same packaging command again.